Two skills, one for monitoring checks and one for Playwright tests, are packaged together in a single Claude marketplace plugin. Work on monitoring checks falls to the skill called `checkly`, while guidance on writing and debugging Playwright tests comes from the skill called `playwright-best-practices-for-agents`. The plugin that contains this pair is Checkly.